`transport` goes unused on `DefaultHttpxClient` whenever `proxy` is passed alongside it. `DefaultHttpxClient` is the class that the Anthropic Python SDK offers for customizing its `httpx2` HTTP client, and it accepts both arguments. With the two together, requests to the Claude API travel through the proxy and skip the transport.

```python
from anthropic import Anthropic, DefaultHttpxClient

client = Anthropic(
    http_client=DefaultHttpxClient(
        proxy="http://my.test.proxy.example.com",
        transport=...,  # your transport, not used because proxy is set
    ),
)
```